**The evidence standard for results and baseline**

The evidence standard in a measured latency search, which tests speed changes to a Claude API workload on an eval, is three full passes for each result and three for the baseline (the current setup). The final re-run is one of the three. Passes run to remove kept changes also contribute: each one counts for every configuration it includes. A result that ends with fewer than three full passes is reported as provisional.